**Deciding whether Resumable Messages fits**

Resumable Messages (beta, Claude API) suits an application in three cases: an assistant turn needs more output than one request allows, a turn needs more time than one request allows, or long responses stop in the middle of a sentence or a tool call. The feature pauses a turn and supplies a resumption token, which a later request uses to continue. Long responses are its intended use. A short response might come back with no token at all, so code should not assume that one is always present.